**Error: an administrator must grant app permissions**

Seeing a message that an administrator has to grant app permissions means you tried to link a Microsoft work or school account to Claude before setup was done. Ask the Microsoft Entra Global Administrator at your organization to complete consent. If your Claude plan is Team or Enterprise, also ask the owner of your Claude organization to turn on Microsoft 365 in organization settings. These are the prerequisites for the Microsoft 365 connector.